**I had Claude run my publishing script in its code sandbox, and the Claude Enterprise Plugins API returned 403. That has to be a missing scope on my Enterprise Admin API key, doesn't it?**

A missing scope is one cause of a 403, but look at `error.details.error_code` before you touch the key. If it reads `sandbox_egress_restricted`, the problem is where the call originated: the request was sent from a sandbox in which Claude runs code, and that sandbox has restricted network access.

The fix is to change where the request runs. Send it from outside the sandbox, for example by running the same script from your own machine or pipeline.